**Q: I ran `claude mcp list` and one server shows a helpful error message after its status, while another just says `✘ Connection error` with nothing else. Is the output getting cut off?**

The output is complete. Claude Code deliberately appends no detail to an MCP server's `✘ Connection error` status. The exception text it would print there can embed the expanded server URL, and that URL can carry secrets.

The server with a message is in a different state, `✘ Failed to connect`. For that status, Claude Code adds the HTTP status or error code and any error text the server returned, with credential-like text redacted and the expanded URL left out. Either status describes a problem connecting to that server, and neither means the list command itself failed.